While watching her agent work live, a QA engineer sees a helper thread appear, deliver some guidance from a more capable model, and shut down. She assumes its details are gone, so she starts writing code to capture token counts before it closes.

No race is needed. In Claude Managed Agents (beta header `managed-agents-2026-04-01`), each consultation with an advisor, the stronger model named in the agent's `multiagent` roster, is a fresh thread that terminates itself when it delivers. A completed consultation is a terminated thread with `status` set to `terminated`, and it stays retrievable afterward. She can fetch it after the turn using the id from its `session.thread_created` event. In the Python SDK (`anthropic>=0.121.0`):

```python
BETAS = ["managed-agents-2026-04-01"]
thread = client.beta.sessions.threads.retrieve(thread_id, session_id=session.id, betas=BETAS)
print(thread.status)  # terminated
print(thread.usage.input_tokens, thread.usage.output_tokens)
```